"My colleague saved all her Claude chats to a file for her new laptop, but I can't find that option anywhere," says a building inspector who uses Claude Desktop connected to Claude for Government.

The option is the **Export** button on the **Import & export** page in **Settings**, which saves Claude Desktop data to a zip file for import on another computer. When the page has no **Export** button, take two steps in order. First, update Claude Desktop, since moving data between computers needs version 6.6395.0 or later. Then ask your administrator, because the button shows when your organization allows the move. A tenant administrator or organization owner controls that with the **Export and import between computers** switch in the admin portal.